Which of the two 5.6 models allows a choice of hosting on Microsoft Foundry? Claude Sonnet 5.6 does, as it can run either Hosted on Azure or Hosted on Anthropic. With Claude Opus 5.6 there is nothing to choose, because Hosted on Azure is not offered for it. A Foundry project that selects Opus 5.6 is thereby using the Hosted on Anthropic option.